Claude artifacts, the docs, decks, designs and other work Claude builds on their own pages, can be started in four places: on the web, in the Claude desktop app, in the Claude mobile app, or in Claude Code. The mobile app also supports editing for three kinds of artifact, namely a doc, a deck or a design.